**`models.settings` entries whose ID extends a known model's ID**

`models.settings` adds models to the catalog of a self-hosted Claude Managed Agents server, and two of its rules depend on the added ID. Normally an added model must state `fast_supported`, which says whether it accepts `speed: "fast"`, and its `max_tokens` defaults to `64000`. Both rules are lifted when the ID is a known model's ID followed by a hyphen and more text. In that case `fast_supported` can be left out, and the `64000` default does not apply.